After a name change, a budget officer named Ruth gets a new address in her agency's directory. Felix, the administrator, wonders which system Claude for Government will follow for the address it shows: the directory, or the email that comes along when she logs in.

For users managed by the directory through SCIM, the protocol by which an identity provider pushes users and groups, the directory is the one that counts. Claude for Government keeps the displayed email address in step with the directory and ignores the email in the sign-in token. Since Ruth is a directory-managed user, Felix looks to her directory entry for the address shown. If her active account were not yet linked to that entry, the directory's request to change her email address would be refused with a 409 error.